**SNOMED CT Terminology is read-only**

The SNOMED CT Terminology connector for Claude contains only read-only tools, and it never modifies terminology data. The rule applies to every tool, with no exception for any of them. Claude can use the connector to search, validate and expand concepts from the SNOMED CT clinical terminology, but none of those operations changes what is stored.